**The placeholder score in run_test_case**

The hardcoded `score = 10` in `run_test_case`, the Python function that runs and grades one test case in the Claude Academy course "Claude with Amazon Bedrock", is a stand-in for grading logic that has not been written yet. It lets a developer test the overall structure of the evaluation pipeline from dataset to results. Every response receives the same 10, so the number says nothing about whether Claude's output is correct.

```python
    output = run_prompt(test_case)
    # TODO - Grading
    score = 10
```